# The life of a wrapped MCP tool call

In Claude Managed Agents (beta), a self-hosted sandbox worker can act as the client of an MCP server on your own network. The server's tools are presented to the agent as custom tools, meaning tools that your code runs.

Before any call takes place, the agent needs a declaration for each tool. You list the server's tools and copy three fields from each one: the MCP `name`, `description`, and `inputSchema` correspond one to one to the custom tool's `name`, `description`, and `input_schema`. In Python, for an MCP `tool` object, the declaration is:

```python
from typing import Any, cast

declaration = {
    "type": "custom",
    "name": tool.name,
    "description": tool.description or tool.name,
    "input_schema": cast(Any, tool.inputSchema),
}
```

From then on, a wrapped tool is called just as any other custom tool is. The agent first emits an `agent.custom_tool_use` event. The worker in your sandbox then passes the call, provided it is allowed, to the server through the MCP session it keeps open. Last, the worker takes the server's response and posts it as the `user.custom_tool_result` that the agent is waiting for.

This sequence matches what Anthropic sees. It receives the declared tool definitions, the input of each call, and the result that the worker sends back. The conversation between worker and MCP server runs on your network.

The middle step is the one that can hang. A timeout on the worker's MCP client session handles that case. In Python it is set when the session is built from the transport's `read` and `write` streams:

```python
from datetime import timedelta
from mcp import ClientSession

ClientSession(read, write, read_timeout_seconds=timedelta(seconds=60))
```

With this setting, a tool call that never returns ends as an error result and does not stall.